**Leadership wants Managed Agents and wants to stay on a cloud provider. Is preserved thinking for agents limited to the direct Claude API?**

It isn't. Besides the Claude API, two cloud offerings list preserved thinking for Managed Agents as well as the Messages API: Claude Models on Google Cloud (Anthropic managed) and Claude Platform on AWS. The feature determines whether Claude can use a thinking block from an earlier turn.

The Claude API and the Anthropic managed Google Cloud offering each list nine models. Claude Platform on AWS lists seven, without Claude Mythos 5.2 and 5.1. Both Amazon Bedrock offerings, the Google managed offering, and both Microsoft Foundry hostings list preserved thinking for the Messages API only.